Three sources of tokens go beyond the definition overhead when Claude operates a computer. Images come first: screenshots and zooms returned in tool results are billed as image input. Execution results sent back to Claude are the second. The third appears only if bash or text editor tools are used in the same setup, since each of those has separate token costs. All of this falls under standard tool use pricing, which the computer use tool follows.